A supply chain coordinator at a snack manufacturer has won a contract with a grocery chain. The chain will exchange orders and invoices only as standardized electronic documents, and she has to get this new partner set up in Celigo and then watch the traffic once it starts.

The Celigo plugin in the Claude marketplace includes the `building-b2b` skill for this kind of work. It is for building Celigo B2B Manager EDI integrations, where EDI means electronic data interchange between businesses. The skill covers trading partner onboarding, EDI profiles, file definitions, X12/EDIFACT flow patterns, and transaction monitoring. Onboarding, profiles and file definitions match her setup stage, the X12/EDIFACT patterns address how the documents move, and transaction monitoring addresses the exchanges after launch.